Converting old family-tree files is the job that a genealogy app hands to a Claude agent. The developer wants that work to happen in the cloud, with network access kept narrow but with package managers still allowed.

In Claude Managed Agents (beta), this setup is described by an environment, which a session later refers to through `environment_id`. It is created with `POST /v1/environments`, and the body has two parts, a `name` and a `config`:

```bash
curl -X POST https://api.anthropic.com/v1/environments \
  -H "Content-Type: application/json" \
  -H "x-api-key: $ANTHROPIC_API_KEY" \
  -H "anthropic-version: 2026-10-21" \
  -H "anthropic-beta: managed-agents-2026-04-01" \
  -d '{
    "name": "my-dev-env",
    "config": {
      "type": "cloud",
      "networking": { "type": "limited", "allow_package_managers": true, "allow_mcp_servers": true }
    }
  }'
```

Within `config`, `"type": "cloud"` gives the kind of environment. The nested `networking` object has its own `type`, here `limited`, and the two flags `allow_package_managers` and `allow_mcp_servers`, both set to `true` in this request.